Lena volunteers on an open-source library that parses recipe files. The features she gets from her AI assistant look right at first, but users later report odd inputs that break them. She suspects the assistant never had a firm idea of what "done" meant.

A test-driven approach in Claude Code addresses that gap. It often produces more robust code because Claude has clear success criteria to work toward. Test-driven here means that the tests come before the implementation. Lena shows Claude the relevant parser files, has it brainstorm test cases that would validate the feature, picks the most relevant ones and has Claude write them. Only then does she ask for code that passes those tests, and Claude iterates until all of them pass. The odd inputs her users reported are natural candidates for the tests she selects.